A junior engineer building his first app on the CrowdStrike Falcon platform had read the documentation, yet his commands kept failing. Once he had left off a flag, and another time he had created a folder by hand instead of letting the tooling register it.

Both mistakes are ones the CrowdStrike Falcon Foundry plugin for Claude is designed to catch. Its listing says the plugin enforces platform-specific patterns that are difficult to learn from documentation alone. One mechanism is the CLI guard hook, which validates commands to prevent common failures. The examples given are missing `--no-prompt` flags and manually created directories that bypass the app's manifest. When he builds the app through Claude with the plugin installed, the hook performs that validation on the commands.